**OpenAlex connector: checking a bibliography**

The OpenAlex connector for Claude can check a list of references, according to its marketplace listing. The user pastes a bibliography into Claude, and every reference is checked against the OpenAlex index of scholarly works. The listing names two outcomes of the check: DOIs (digital object identifiers) are filled in, and fabricated citations are flagged.